A junior developer is building the discussion thread under a ticket and wants to show who wrote each note and whether it was changed afterward. The Canopy build plan, part of Anthropic's archived `riv2025-long-horizon-coding-agent-demo` repository, defines comments for its JIRA-like app with two Zod schemas in `shared/src/schemas/comment.ts`:

```typescript
export const CreateCommentSchema = z.object({
  issueId: z.string().uuid(),
  body: z.string().min(1),
});

export const CommentSchema = CreateCommentSchema.extend({
  id: z.string().uuid(),
  authorId: z.string().uuid(),
  isEdited: z.boolean().default(false),
}).merge(TimestampFields);
```

Creating a comment takes a UUID `issueId` and a `body` of at least one character, so an empty comment is invalid. The full `CommentSchema` supplies what the thread view needs: `id`, `authorId`, an `isEdited` flag that defaults to false, and the `createdAt` and `updatedAt` timestamps merged in from `TimestampFields`.